**Strict tool use, forced tool use and structured outputs**

Strict tool use, a Messages API feature, holds Claude's tool inputs to the tool's JSON Schema. Forced tool use, also in the Messages API, addresses a different matter: it makes Claude call a tool, or one specific tool, instead of answering directly. Structured outputs apply to the response itself, which follows a JSON schema that the developer gives. Typed structured output helpers in the SDKs generate that schema from a type in the application's code and parse Claude's response into the same type.